Sharing one short-lived model gateway token among the sessions of a self-hosted Claude Managed Agents server is appropriate only if the token identifies your organization and names no person. For such a token, the HTTP callback that you built for the `oauth_exchange` supplier can reply with status `200` and this body:

```json
{ "assertion": "<signed JWT>", "reuse": "deployment" }
```

A token tied to a single user should stay with the session that asked for it. That is the default behavior, and the callback can state it explicitly by setting `reuse` to `session`.